**Q: Finance keeps asking what we're getting back from Claude Code. Lines of code don't mean much to them. Is there something closer to a return figure?**

Show them the Value tab of Claude Code analytics. It summarizes usage and cost data so you can see at a glance what Claude Code is returning to your organization, and it presents three figures: estimated productivity lift, cost per commit, and estimated annual value. On a Team or Enterprise plan, an Owner or Primary Owner opens it by clicking their initials or name in the lower left corner, going to **Analytics > Claude Code**, and selecting "Value." The formulas behind the tab are displayed inline, and their inputs can be adjusted to your organization's assumptions.